Game designers at a studio that licenses Claude-driven character dialogue to other developers also use Claude for their own daily work. The studio keeps that staff usage in an internal organization, separate from the one carrying customer traffic, and has just set up Enterprise Frontier Safeguards (EFS), a beta feature, in a new workspace there. A developer begins sketching a homemade test plan to find out whether the setup worked.

A procedure already exists. To verify EFS in an internal organization, the developer follows the "Check your setup" steps in the EFS setup guide.

Two conditions matter before any requests go out. An internal organization that was created in the Verification Portal can't send requests until it has credits or a contract of its own. And if the studio uses US-only inference, each workspace in the internal organization should be checked for that setting first.